**Q: We've been burned by bots that re-escalate forever. What does the oncall-kit example do when nobody acknowledges a page?**

It escalates exactly once, never in a loop. In the fictional webshop policy in anthropics/oncall-kit (examples/run1-webshop/ONCALL.md), a page-severity finding left unacknowledged for 15 minutes is escalated to @eng-escalation. An ack means a reply or a 👀 from a person in the incident thread; posts by bots do not count. If the escalation is not acknowledged either, there is one terminal step: an @here in `#checkout-oncall` prefixed with `[UNACKED]`, with the rabbit-holes-eliminated list attached. The 15-minute timeout and the group name are example values.